**Did Claude Desktop get any new options for where inference runs? We're an IT team and want to know what changed recently.**

Yes. Anthropic's changelog entry of December 10, 2026, titled "Claude Desktop adds new AWS and Google Cloud providers," announced two additional inference providers. One is Claude Platform on AWS, and the other is Claude Models on Google Cloud (Anthropic managed). The announcement applies to organizations that run Claude Desktop on third-party (3P), the setup in which model inference is routed through a provider that the organization configures. If your organization runs Claude Desktop that way, you can choose either of the two as your inference provider, starting in Claude Desktop version 19.9903.0.